**Twenty-four tools across five areas of digital asset data**

Twenty-four tools, spread over spot markets, indices, futures, options and news, make up the toolset of one Claude marketplace connector for crypto data. Futures is the largest area with nine tools, spot and options follow with six apiece, indices have two, and news has just `fetch_news`. The listing with this total of 24 is "CoinDesk", the CoinDesk Data & Indices Connector.